**Questions and answers on the tunnel certificates data source in the Anthropic Terraform provider**

*What does `anthropic_beta_tunnel_certificates` do?*
It is a data source in the Anthropic Terraform provider, which is beta pre-release software. For a given tunnel it lists the registered certificates, and the results arrive in the read-only `items` attribute list.

*Which beta value does it send?*
`mcp-tunnels-2026-06-22` always goes out in the `anthropic-beta` header when this data source is used.

*Does setting `betas` replace that value?*
No. The optional `betas` argument is a list of strings whose values are sent in addition to `mcp-tunnels-2026-06-22` and in addition to the provider's `betas`. The header can thus draw on three places: the fixed value, the provider's list and the data source's list.

*How is a certificate's fingerprint expressed?*
Each item's `fingerprint` is the SHA-256 fingerprint of the certificate's DER encoding, given as lowercase hex. A fingerprint from elsewhere is comparable when it uses the same algorithm, SHA-256, over the same DER encoding, and a character-for-character match also depends on lowercase hex.

*Does `created_at` give the date on which a certificate was issued?*
The attribute indicates when the certificate was registered. Like `expires_at` and `archived_at`, it is an RFC 3339 datetime string.

*When are the timestamps null?*
`expires_at`, the time of expiry, is `null` if the certificate does not expire. `archived_at`, the time of archiving, is null if the certificate is still in the trusted set.